**Design note: which interface handles each job in a reseller's back office**

A company resells Claude API access and serves some customers through Microsoft Foundry. Its back office registers customers and fetches usage figures, and these jobs use different interfaces.

*Registering customers.* End-customer attribution relies on user profiles, one for each customer company. They are a separate API from the Admin API, and on the Claude API they take a Developer API key or a token with the `workspace:developer` scope. A Python service registers a customer with `client.user_profiles.create(...)`, and a TypeScript service does so with `client.userProfiles.create(...)`. Microsoft Foundry has no `/v1/user_profiles` endpoints, a gap it shares with Amazon Bedrock and Vertex AI, so registration happens in the company's Claude API organization.

*Preparing Foundry.* Two things are settled before any profile ID is sent from Foundry. The organization that holds the Foundry resource is linked to the organization containing the profiles. The deployments are also checked for hosting, because attribution on Foundry is limited to deployments hosted on Anthropic.

*Fetching usage and cost.* Two separate offerings have similar names. The Usage and Cost Analytics API appears in current SDK releases under `client.beta.organization`, through `.analytics.usage` and `.analytics.cost`, and serves both Console and Claude Enterprise organizations. The older reports, `GET /v1/organizations/usage_report/messages` and `GET /v1/organizations/cost_report`, are legacy but still supported. They are curl-only: the SDKs have no methods for them, so any job that depends on them makes raw HTTP calls. This back office wants its reporting inside the SDK, so it uses the Usage and Cost Analytics API.